**Q: We're moving our Java code from the `InvokeModel` API to the `bedrock-mantle` endpoint on Amazon Bedrock. Do we need a new library?**

No new artifact is needed. In the Anthropic Java SDK, `com.anthropic:anthropic-java-bedrock` contains the backends for both Bedrock endpoints, so the change is the class you pass to `.backend()`:

* `BedrockBackend` serves the `InvokeModel` API on the `bedrock-runtime` endpoint.
* `BedrockMantleBackend` serves the `bedrock-mantle` endpoint.

Both classes are created with either `fromEnv()` or `builder()`. After the move, the client setup looks like this:

```java
AnthropicClient client = AnthropicOkHttpClient.builder()
    .backend(BedrockMantleBackend.fromEnv())
    .build();
```

The Bedrock artifact still sits beside the base `anthropic-java` dependency, at the same version.